**Q: Sosa Governor hooks: how many, and when do they fire?**

There are three. The Sosa Governor plugin, which supplies SOSA (Supervised, Orchestrated, Secured, Agents) governance for Claude Code, lists them in its Claude marketplace entry, and each one runs at a particular moment:

- PreToolUse runs before a tool call.
- PostToolUse runs after a tool call.
- SessionStart runs when a session starts.

Two of the hooks therefore sit on either side of a tool call, while the third is tied to the beginning of a session. Alongside these hooks, the plugin also ships the sosa-governor skill for on-demand governance audits, compliance checks and reporting.